`upload-to-wise` is the skill in the Paycor WISE Assistant plugin for Claude that handles documents going into Paycor. According to its description, it should be used whenever the user wants to put a document into their Paycor records. Sample requests include "attach this certificate to employee Z" and "upload this signed form to Paycor", as well as asking to file a W-4.